At startup, Oksana's Python app checks whether Claude is able to hand a large, many-step job to another agent. She looks through the session's list of tools, sees an entry called `Task`, and wonders whether the capability she wanted is missing.

It is there. The built-in Claude Code tool for this is `Agent`, which launches a new agent to handle complex, multi-step tasks autonomously. `Task` is its previous name. For backward compatibility, the `tools` list in the Python Agent SDK's init `SystemMessage` reports the tool as `Task`, so her startup check on that list should look for `Task`.

The old name also still works: `Task` is accepted as an alias for `Agent` when the tool is available to the session.